**Q: Claude Code shows `Connection error` for my MCP server, no details. Will updating get me a real message?**

No. Claude Code adds no failure detail to the `Connection error` status on any version, so an update won't reveal the cause. Go straight to testing the server outside Claude Code.

For an HTTP server, which is hosted at a URL, send a request to that URL:

```bash
curl -I https://mcp.sentry.dev/mcp
```

In PowerShell, type `curl.exe` in place of `curl`.

For a stdio server, which runs as a local process, run its configured command in your terminal to see the underlying error. With the Playwright server, that is:

```bash
npx -y @playwright/mcp@latest
```

Substitute your own server's URL or command.